The `rivet-sdk` skill is part of the Zoom plugin, a partner-built Claude plugin kept at `partner-built/zoom-plugin` in Anthropic's GitHub repository anthropics/knowledge-work-plugins. It is a reference skill for the Zoom Rivet SDK. Its description says to use it after routing to a Rivet-based server workflow, when implementing auth handling, webhook consumers, API wrappers, multi-module composition or Lambda receiver patterns.

```yaml
name: rivet-sdk
description: "Reference skill for Zoom Rivet SDK. Use after routing to a Rivet-based server workflow when implementing auth handling, webhook consumers, API wrappers, multi-module composition, or Lambda receiver patterns."
```